**Writing a thin HTTP wrapper for Claude skills. How many routes do I need to cover?**

Eight, all under the base path `/v1/skills` of the Claude Platform Skills API. They split into two groups of four. Skills can be created, listed, fetched and deleted, and each skill's versions support the same four actions.

```
POST   /v1/skills
GET    /v1/skills
GET    /v1/skills/{id}
DELETE /v1/skills/{id}
POST   /v1/skills/{id}/versions
GET    /v1/skills/{id}/versions
GET    /v1/skills/{id}/versions/{version}
DELETE /v1/skills/{id}/versions/{version}
```

The first four lines act on skills, and the last four act on versions of the skill named by `{id}`. Your wrapper therefore needs three HTTP methods (`POST`, `GET`, `DELETE`) and two path parameters, `{id}` and `{version}`.